**Will the skills in our repo work in a Claude Tag channel?**

*We've built up a bunch of Claude Code skills in our repository, and now some of the team wants to use that repo in Claude Tag. I figured those skills only load in Claude Code and we'd have to set them up a second time. True?*

That assumption is mistaken for project skills. A project skill is one stored in the repository's `.claude/skills/` directory and shared by committing that directory to version control. Once committed to the repo, those skills also load when the repo is used in a Claude Tag channel.

The condition is that the skills are committed, so make sure `.claude/skills/` is checked in to the repository that the channel uses.